The `managed-agents/mcp-server-typescript` quickstart in Anthropic's claude-quickstarts repository is an MCP (Model Context Protocol) server built on a frontend/backend split. Claude Desktop is the frontend and Claude Managed Agents is the backend. The Claude that a user types to in Desktop serves as a relay. It calls the `send_message` tool with the user's words, calls `wait_for_idle` to block until the managed agent finishes, and then displays the reply. Tool use, code execution and repo edits all happen inside the Managed Agents session, not in Desktop.